A port-logistics company buys most of its computing from Google Cloud and AWS. Its container-stacking planner is meant to use Claude Mythos Preview with a reasoning allowance chosen per request, and the developer must say where those calls will go.

They go to the Messages API on the Claude API. The per-request allowance is extended thinking, and Claude Mythos Preview is listed for it there as available. No offering on Amazon Bedrock, Claude Platform on AWS, Google Cloud or Microsoft Foundry lists that model for the feature.

With the Python SDK:

```python
client = anthropic.Anthropic()

response = client.messages.create(
    model="claude-mythos-preview",
    max_tokens=16000,
    thinking={"type": "enabled", "budget_tokens": 10000},
    messages=[{"role": "user", "content": "Order these 12 containers for loading."}],
)
```

`budget_tokens` must be at least 1,024 and below `max_tokens`. Extended thinking is deprecated as a feature, so adaptive thinking is preferred on any model that accepts both.